A cloud call from a Claude Code session may come back as a 403 containing `operator blocks S3 and Cloud Storage copies` or `a call that its operator blocks`. Either phrase means the refusal comes from your own configuration of the self-hosted Agent Proxy. If the body suggests an alternative, switch to it; otherwise look again at which call types you chose to block. The setting responsible is `SELF_HOSTED_AGENT_PROXY_BLOCK_DANGEROUS_CLOUD_CALLS`.